What a user approves and what a host application verifies for a skill served over the Model Context Protocol is a list of its files, each described by URI, digest and size. The only permitted alternative to that list is the string `"dynamic"`. If a skill entry has neither, SEP-2640, the Final Skills Extension proposal created 2026-04-23, declares it invalid and bars hosts from loading it. The mandatory field that holds either form is `resources`.